**Our SPIFFE identities come from a commercial product, not SPIRE. How do we test Claude API federation without `spire-agent`?**

Use that product's CLI or Workload API client to fetch a JWT-SVID (the signed JWT holding the workload's identity), then decode its payload. The check is the same as with SPIRE, and it belongs before any Anthropic SDK integration. Confirm three claims:

- `iss` is the URL you registered as the federation issuer (with SPIRE, the OIDC Discovery Provider URL).
- `sub` is the workload's SPIFFE ID.
- `aud` contains `https://api.anthropic.com`.

When these match what your federation rule expects, run the SDK sample to perform a real exchange. Anthropic requires `iss` and `iat`, which the JWT-SVID spec does not mandate, so configure your product to populate both.